# Glossary: Fields for Files, Vaults and Sessions in Claude Managed Agents

The terms below come from the beta Managed Agents calls in the TypeScript SDK (`@anthropic-ai/sdk`), which sit under `client.beta`. An agent is a reusable, versioned definition, and each session references an agent that already exists.

**`resources`.** This optional array on `client.beta.sessions.create` mounts uploaded files into the session. A file entry looks like `{ type: "file", file_id: file.id, mount_path: "/data.csv" }`.

**`file_id` and `mount_path`.** The first holds the `id` that the upload returned. The second names the path where the file is mounted. With `type: "file"`, they make up the three fields of a file entry.

**`mcp_server_name`.** An `mcp_toolset` entry in the agent's `tools` array uses this field to identify its MCP server. The value is a name such as `"my-tools"`, copied from the `name` in `mcp_servers`. It is not a URL.

**`scope_id`.** Set to `session.id` on `client.beta.files.list`, and sent with `betas: ["managed-agents-2026-04-01"]`, this parameter selects the files associated with one session. Mounted inputs come back along with outputs.

**`downloadable`.** Each listed file carries this field. Skip a file when the value is false.

**Indexing lag.** Output files take about 1-3 seconds after the `session.status_idle` event to show up in `files.list`. If the list is empty right after that event, retry once or twice.

**`status` and `usage`.** Both fields are on the object that `retrieve` returns:

```typescript
const session = await client.beta.sessions.retrieve("sesn_011CZxAbc123Def456");
console.log(session.status, session.usage);
```